Where a subagent's definition lives determines which creation method a Claude Agent SDK developer is using. A definition written in application code goes into the `agents` parameter of the `query()` options, which is the approach recommended for SDK applications. A definition kept as a markdown file goes into a `.claude/agents/` directory. With no definition at all, Claude can still delegate a focused subtask to a separate agent instance, because the `general-purpose` subagent is built in.